An engineering manager learns that a demo his team installed from Anthropic's examples has been relocated. He asks whether it now does something different and what his team's onboarding notes must change.

The demo is the road trip planner for Claude Managed Agents, Anthropic's hosted agent runtime. It moved from anthropics/claude-cookbooks to anthropics/claude-quickstarts, and the app demonstrates the same four features as before. Three things changed in the move:

- Setup and teardown now use `./agents/setup.sh` with the `ant` CLI and `./agents/teardown.sh`. The commands `npm run setup` and `npm run teardown` are gone.
- Configuration is read from `.env`, not `.env.local`, and resource IDs are named `CLAUDE_*`, not `ROADTRIP_PLANNER_*`.
- The directory is `roadtrip-planner`, with a hyphen.

His notes need edits to the commands, the configuration file and ID names, and the path.